**Q: What goes into a formal report from `/analyze` in Anthropic's Data Analyst plugin?**

A formal report is the `/analyze` skill's term for a comprehensive investigation, and the skill specifies five parts for it. The list starts with an executive summary containing the key takeaways. Next is a methodology section that explains the approach and the data sources, followed by detailed findings with supporting evidence. The fourth part covers caveats, limitations and data quality notes, and the fifth gives recommendations and suggested next steps. The skill offers this request as its formal report example:

```
/analyze Prepare a data quality assessment of our customer table -- completeness, consistency, and any issues we should address.
```